**Experiment card: Anthropic's elapsed-time runs on Claude Opus 5.5**

**Purpose.** To measure what happens when an agent is told that time matters and is shown a clock of elapsed seconds before every request.

**Date.** September 24, 2026.

**Platform and settings.** Claude API, Claude Opus 5.5, adaptive thinking at its default, production safety classifiers enabled, `max_tokens` of 128,000, streamed responses.

**Configurations.** A single agent at `medium` effort (the default for this model) and at `low`; the single agent at `medium` with the sentence and clock; a team at `medium` with and without them.

**Clock origin.** Zero was the first token of the first response, not the moment the task began.

**Pricing rule.** Public list prices, model tokens only, billed as for a customer with a cache breakpoint at the end of each request and the 5-minute cache lifetime. Each request reads the prior prompt from the cache and writes the remainder. An attempt's opening request writes its full prompt, as does any request starting over 5 minutes after the last one.

**Reading the team results.** The lead could start any number of same-model helpers but seldom did. Without the sentence and clock it delegated in 5 of 300 attempts on DRACO (deep research), 13 of 1,479 on Humanity's Last Exam (HLE), and 0 of 280 on the physics set, so the results largely show a lead working by itself.

**Reading the HLE score.** The single agent's score change differed by grader (95% intervals):

| Grader | Change | Interval |
| --- | --- | --- |
| Claude Opus 5 | 0.9 lower, not clear | 2.5 lower to 0.7 higher |
| Claude Opus 4.6 | 1.9 lower | 0.2 to 3.7 lower |